Omar is building a custom browser video room for remote music lessons on Zoom's technology. He looks through his setup options for somewhere to ask for more detailed logs and can't tell where that setting belongs.

He is using the Zoom Video SDK for Web, and the example in the Zoom plugin's testing guide, in Anthropic's knowledge-work-plugins repository, turns on debug mode with a separate call, `ZoomVideo.setLogLevel('debug')`:

```javascript
const client = ZoomVideo.createClient();

await client.init('en-US', 'CDN', {
  enforceMultipleVideos: true,
  stayAwake: true,
  patchJsMedia: true,
  leaveOnPageUnload: true,
});

// Enable debug mode
ZoomVideo.setLogLevel('debug');
```

The client comes from `ZoomVideo.createClient()`. Its `init` takes `'en-US'`, `'CDN'` and an options object, where the example sets `enforceMultipleVideos`, `stayAwake`, `patchJsMedia` and `leaveOnPageUnload` to `true`. The log level is set on `ZoomVideo` itself, after initialization in this example, so Omar adds that line below his `init` call.